The class `BetaManagedAgentsAutoPolicy` comes with a version requirement: Anthropic Java SDK 2.63.0 or later. It expresses the `auto` permission policy of Claude Managed Agents (beta), which lets an agent's tool call pause until it gets approval.

```java
import com.anthropic.models.beta.agents.BetaManagedAgentsAutoPolicy;

var policy = BetaManagedAgentsAutoPolicy.builder().build();
```

Paused calls are answered in the loop that streams session events. Answer `deny` for an unwatched run, and never answer `allow` to all of them.